Charges at a consulted model's rates appear when a Claude Managed Agents (beta) session asks that model for mid-turn guidance, such as help planning an approach or a review of work. Only the primary thread is able to make this request, so a subagent working on a delegated task in its own thread can't. Developers on Amazon Bedrock don't have the option. The consulted model is called the advisor.